# Keeping agent configuration in code (Python Agent SDK)

When a developer wants a pull request reviewer configured in Python rather than by user, project or local settings files, the Python Agent SDK call declares its subagent and allowed tools inline and supplies an empty `setting_sources` list.

```python
import asyncio
from claude_agent_sdk import AgentDefinition, ClaudeAgentOptions, query


async def main():
    async for message in query(
        prompt="Review this PR",
        options=ClaudeAgentOptions(
            setting_sources=[],
            agents={
                "code-reviewer": AgentDefinition(
                    description="Reviews code changes",
                    prompt="You are a code reviewer. Report issues in the diff.",
                ),
            },
            allowed_tools=["Read", "Grep", "Glob"],
        ),
    ):
        print(message)


asyncio.run(main())
```

This pattern is called an SDK-only application. Version 0.1.59 and earlier treated `[]` as an omitted option, and managed policy loads regardless of the list.